Every Friday, an operations analyst at a ski resort company retypes a list of Claude-enabled Slack channels into a Terraform variables file. A developer wants to read that information directly, without taking over management of anything.

Terraform data sources fit, and the Anthropic provider offers them for Claude Tag (beta, Claude Enterprise organizations only) in singular and plural pairs:

| Data source | Reads |
| --- | --- |
| `anthropic_beta_claude_tag_slack_channel` | One channel |
| `anthropic_beta_claude_tag_slack_channels` | Channels set up in a workspace |
| `anthropic_beta_claude_tag_slack_workspace` | One workspace |
| `anthropic_beta_claude_tag_slack_workspaces` | Your workspaces that are set up |
| `anthropic_beta_claude_tag_bundle` | One Bundle |
| `anthropic_beta_claude_tag_bundles` | The organization's Bundles |
| `anthropic_beta_claude_tag_bundle_target` | One Bundle target |
| `anthropic_beta_claude_tag_bundle_targets` | A Bundle's targets |

A Bundle target attaches a Bundle to a channel or workspace. For the Friday list, `anthropic_beta_claude_tag_slack_channels` replaces the retyping.